**Architecture decision record: one OAuth app for Claude login across our surfaces**

**Context.** Our invoicing product has a website and a connector in Claude. Each new customer currently creates a separate login with us, and some quit during that step.

**Decision.** We will add signing in with Claude, a Claude Platform feature, and register one OAuth app for it. Registration gives us a client ID. The connector and the website share that single registration, so no second app is needed.

**Reasons.** New users can sign up with the Claude account they already have instead of making another login, which reduces drop-off at sign-up. The resulting account works from the connector and from the website alike. The protocol is also one that our team knows: the feature uses Claude Platform OAuth, each sign-in is an OpenID Connect (OIDC) authorization code flow with Proof Key for Code Exchange (PKCE), and Anthropic serves as the OpenID provider.

**Out of scope.** Finance asked whether customers who approve the sign-in could pay for the Claude usage inside our product. Approval covers login alone. It doesn't allow our app to use Claude on the user's behalf or to bill them. Customer-paid usage calls for Linked billing, a separate feature that needs its own decision record.

**Risks accepted.** Signing in with Claude is a Beta Service. It is prerelease software provided under our agreement with Anthropic, such as the Commercial Terms of Service, together with the Service Specific Terms. Endpoints, parameters and behavior can change during the beta, and the feature might not be suitable for production use. One engineer will own updates to the integration while the beta lasts.